Claude Tag, in the on-call setups described by Anthropic's November 13, 2026 guide for startups, has Claude read each item as it lands in a Slack triage channel, investigate the codebase and the tools it can access, and share its findings. A contained fix results in a draft pull request. Anything else is routed to the right person with the investigation attached. In these setups a person reviews every fix before it merges, and someone has to start the investigation themselves only for genuinely new problems.